A message such as "Summarize this long text" does not make Claude start writing the summary immediately. The text has to be split into smaller units, each unit has to be turned into a mathematical representation, and context drawn from the neighboring text has to be added. These operations are called tokenizing, creating embeddings and adding context, and together they form Claude's preprocessing of the input. Producing the output text is a fourth step that follows them.